# How to change one setting in the Employment Counsel plugin's practice profile

The Employment Counsel plugin (`employment-legal`) in Anthropic's GitHub repository anthropics/claude-for-legal keeps a practice profile, the saved configuration describing your employment practice. Its `customize` skill edits that profile without a repeat of the cold-start interview (the plugin's first-run setup) and without hand-editing YAML.

**1. Start the skill.** Type the command, optionally followed by a section name or a description of the change you want:

```
/employment-legal:customize
```

The skill's description also lists trigger phrases: "change my [thing]", "add a jurisdiction", "update my profile", "edit my config" and "customize".

**2. Let it load your files.** Claude is instructed to begin by reading two files, the plugin config and the shared company profile one level above it:

```
~/.claude/plugins/config/claude-for-legal/employment-legal/CLAUDE.md
~/.claude/plugins/config/claude-for-legal/company-profile.md
```

If the plugin config does not exist, or still holds `[PLACEHOLDER]` values, you will be told to run `/employment-legal:cold-start-interview` first, since customize adjusts a profile you already have.

**3. Review the map.** The skill calls for a grouped listing with a one-line summary of each current value. There are ten groups: company / who you are, jurisdictional footprint, risk posture, people, hiring review, termination review, handbook, investigation preferences, workflow, and integrations.

**4. Say what to adjust.** Pick a group or describe the change in your own words.

**5. Confirm.** Claude is to display the existing value, ask for the new one, explain what changes downstream, get your confirmation, and only then write to the config.

Each change is handled singly, and the skill forbids re-asking the whole interview. You can run the command again at any time.